The files and instructions for putting an endpoint detection and response (EDR) sensor in the Claude Cowork virtual machine come from the EDR vendor, and each vendor has its own, so admins work from that vendor's setup guidance. Before starting, they need an MDM tool for Macs, or something that sets registry policy on Windows computers, with Intune and Group Policy as examples. This is the device management requirement of the Cowork EDR integration on Claude Desktop, in beta for Team and Enterprise plans.